**Q: I'm an Owner on Claude Enterprise. I assumed anything outside our BAA stays off until I enable it. Is that how the HIPAA configuration works?**

Not for every feature. The HIPAA configuration brings Claude Code (local mode) and Cowork (local mode) under your Business Associate Agreement (BAA), yet some features that the BAA doesn't cover are available with no action from an Owner. The Claude Code extensions for VS Code and JetBrains are examples, and so are local MCP servers.

Because members can reach these features without you turning anything on, you need to tell them where the line is. Instruct members to keep protected health information (PHI) out of every feature that is marked both "Available" and "Not covered".